**Why Claude Code may show a different gateway fingerprint**

Whenever a device is presented with a changed certificate for the Claude for Government gateway, Claude Code (in early access there) has the user confirm a new fingerprint and repeat sign-in. Some users also see a value other than the one Anthropic's representative supplied, because their network substitutes its own certificate for the gateway's host. Administrators should publish that second fingerprint as well, sourcing it from the team operating the system responsible, which is the network's TLS inspection.